The `/v1/messages` endpoint used with `inference_geo` is the endpoint to which the data handling eligibility of Claude Platform data residency applies. That parameter selects where model inference runs. Two statuses cover this usage: zero data retention is eligible, with restrictions that apply to Covered Models, and HIPAA is eligible. The Covered Models condition is attached to the zero data retention status.